**A design-heavy coding prompt with Sonnet writing and Opus advising (Python)**

For a coding task where the design matters, a Python script can have `claude-sonnet-5` write the answer as executor while `claude-opus-5-6` stands by to provide strategy. The call goes through the SDK's beta namespace and includes the beta header, because the feature behind it, the Claude API's advisor tool, is in beta. Note that your code cannot read this advisor's encrypted advice.

```python
import anthropic

client = anthropic.Anthropic()
advisor = {"type": "advisor_20260301", "name": "advisor", "model": "claude-opus-5-6"}

response = client.beta.messages.create(
    model="claude-sonnet-5",
    max_tokens=16000,
    betas=["advisor-tool-2026-03-01"],
    tools=[advisor],
    messages=[{"role": "user", "content": "Build a rate-limited job queue in Go."}],
)
```